**Q: My local base branch used to stay up to date on its own while I ran worktree sessions in Claude Desktop. Now it falls behind. Did I break something?**

Nothing is broken. Worktree sessions in Code used to update your local base branch in the background, and your checkout's files changed along with it. Claude Desktop v6.6395.0 (2026-11-17) stopped that background update, so worktree sessions no longer do it for you.

When you want the base branch updated, do it yourself with Git:

```
git pull
```